On the `agent_toolset_20260401` entry, `default_config.permission_policy` is the field that gives every tool in the agent toolset the same permission policy. You set it while creating an agent in Claude Managed Agents (beta). This Python SDK call chooses `always_ask`, so each agent toolset call waits for your approval:

```python
agent = client.beta.agents.create(
    name="Coding Assistant",
    model="claude-opus-5-6",
    tools=[
        {
            "type": "agent_toolset_20260401",
            "default_config": {
                "permission_policy": {"type": "always_ask"},
            },
        },
    ],
)
```